Two publisher usernames in a plugin catalog have vanished from GitHub. For one, the repositories still open at a new home; for the other, nothing loads at all. The curator needs to know whether to treat them the same way.

They get different handling. The `owner-liveness-sweep` action in anthropics/claude-plugins-community reports both as `owner_missing`, an owner login that no longer resolves because it was deleted or renamed away, and splits them by disposition. The first gets `verify-successor`: its repos still resolve at a canonical successor location, typically after a publisher rebrand or transfer, so the curator verifies the successor and refreshes or re-pins the listing. The second gets `review`: no repo resolves either, so the curator reviews the entries themselves. The class is reported without failing the run.